A failure that disappears on a second run, with no other change made, has not been repaired: whatever caused it, perhaps a race or a brief dependency blip, remains and will return. The passing re-run is worth recording, but the issue should stay open and be reported as unresolved. Anthropic's claude-tag-oncall plugin sets this rule among the common measurement traps in the checklist that its `incident-investigate` skill consults.